**If the harness and sandbox are split in Claude Managed Agents, Claude still has to wait for the container to boot before it does anything, right?**

No. In Claude Managed Agents, the harness that calls Claude runs apart from the sandbox where code executes, so Claude can start reasoning before any container exists. Waiting on startup is a cost of the single-container design, where harness and filesystem share one container. The split brings two further results. The sandbox stays far away from your credentials. And a whole run can be reconstructed at any point from its session, the append-only log of every model call, tool call and result that links the harness to the sandbox.